Halfway through speed testing a contract-drafting tool on the Claude API, a developer finds that the remaining measuring budget can't run every set of changes on every candidate setup. Her instinct is to drop candidate models until it fits.

A measured latency search cuts in the opposite order. Changes go first: she keeps those with the largest measured effects, along with any that moved the second wait, the other latency measure she is watching.

If that still doesn't fit, she cuts configurations, each being one choice of model, effort and thinking. She keeps the best one for each of the search's two results: the best at no more than today's cost per task, and the best within the cost limit. The money held back for the final re-run is protected, since the plan gets cut before that reserve does.